# How to start using the Commercial Counsel plugin

The Commercial Counsel plugin (`commercial-legal`) in Anthropic's claude-for-legal GitHub repository supports in-house commercial contracts work. Its quick start has three steps, each a single command. Every output is a draft for attorney review, not a legal conclusion.

**Step 1: Get interviewed.**

```
/commercial-legal:cold-start-interview
```

The cold-start interview is the first-run conversation in which the plugin learns how your team works, including its playbook, the team's positions on contract terms. Set aside about ten minutes. Before you begin, gather 5-10 recent signed agreements to share. More is better, and 20 gives a clearer pattern.

**Step 2: Review a contract.**

```
/commercial-legal:review vendor-msa.pdf
```

Put the name of your own contract file after the command; `vendor-msa.pdf` is the README's example. What comes back is a memo that goes through the contract deviation by deviation against your playbook. It includes specific redline language and a named approver.

**Step 3: See what is renewing.**

```
/commercial-legal:renewal-tracker
```

This lists everything with a cancel-by deadline in the next 90 days, grouped by urgency. Keep its coverage in mind when you read the list. The tracker knows only about contracts that were reviewed through the plugin or bulk-loaded from a contract lifecycle management (CLM) system. Contracts that your team signed before installing the plugin need a one-time scan.